**Q: Burden went up. Do I have to redo the whole Claude for Manufacturing interview?**

A: No. In the `onboarding` skill, "our burden went up," "update our labour rate" or "change our margin" re-runs Step 10, the commercial rates step, for the named rates only, and none of Steps 1 to 9. Claude is to show each rate's current state against the proposed value in the draft's internal section, then write only the `### Commercial rates` section after you say yes. One exception applies. A rate set in the environment, through an `MFG_*` variable, cannot be changed this way. Claude is to say by name that the rate is set in the environment and that the variable is where it changes.